**Claude Code returned just `ENOSPC: no space left on device, open <path>.output` with no explanation. I never asked for a .output file, so what is it?**

That file belongs to Claude Code, which captures each Bash and PowerShell command's output under its temporary directory. In versions before v2.1.305, when a full disk kept Claude Code from starting a command, the result contained only the operating system's error text, and your line is an example of it.

Later versions spell it out with a message beginning `The command was not started: this computer's disk is full (ENOSPC)`. Clear space on the volume holding the temporary directory, or restart with `CLAUDE_CODE_TMPDIR` set to a directory on a volume with room, and have Claude try the command again.